Tomás is building a small integration for a media company on Claude Enterprise. His code treats the reply to his group lookup as a plain list and fails as soon as it tries to loop over it.

The reply is an object, and the list sits inside it. The List RBAC Groups endpoint of the Claude API, `GET /v1/organizations/rbac_groups`, is a beta organization endpoint available to Claude Enterprise organizations only. Its response has three top-level fields:

- `data` is an array of `BetaRBACGroup` objects, one per RBAC Group on the page.
- `has_more` is a boolean that says whether more results exist in the requested page direction.
- `next_page` is a string or null, the token for fetching the next page.

Tomás should loop over `data` and declare `next_page` as nullable in his parser.